**Who in my organization can edit or delete Claude Tag Bundles in claude.ai? One of our Claude Tag admins couldn't delete one.**

Creating, editing, and deleting Claude Tag Bundles in claude.ai belongs to organization owners and Claude Tag admins, with one exception that may explain what your admin saw. If a channel rule applies the Bundle, only an organization owner can delete it. A channel rule applies a Bundle to channels by name.

Channel managers and on-call members have narrower powers: they can make limited changes to some Bundles. These roles are the people to ask when the Claude Tag API (beta, Claude Enterprise organizations only) refuses to change a Bundle's contents.